**I always figured a smaller Claude model failing an eval means it just isn't capable enough. Can the prompt be the cause?**

Yes. Leftover cruft in a prompt, typically carried along during a migration from an older model and prompt, can push a cheaper tier below the quality floor, the minimum eval score a configuration has to reach. One measured migration on an ordinary-workload eval showed this directly. The lower tier at low effort failed while the cruft survived, and it passed only when it was probed again with a clean prompt. That configuration turned out to be the cost winner. In a Claude API cost search, a failure recorded under an uncleaned prompt deserves a re-probe after cleanup before you rule the tier out.